**Q: I wrote `CMA_SANDBOX_WORKSPACE_KEEP=0` into `.env` for our self-hosted Claude Managed Agents restore, but my shell profile exports that variable too. Which wins?**

The exported variable overrides `.env`. Note the exported value as your usual one, then unset it in the terminal that you used to start `cma-server`.

This setting controls workspace retention, and its counterpart on Kubernetes is `dispatcher.retentionDays` in each sandbox values file. Idle sessions can lose `/workspace` when sandboxes start after a restore, so record the usual value first and then set `0`. The `0` belongs in the files of the release that you're starting, and you add the line even if those files don't have it.